A one-point shift in an overall eval score from one live run to the next is treated as noise, so it is not the thing to read when comparing runs of a commerce agent. The comparison that counts is which cases failed in each run, taken as a diff. This guidance to compare failure sets belongs to commerce-evals, a skill in the commerce-builder plugin published in anthropics/commerce-agents.